**Which code execution outputs get signed with Content Credentials? PDFs too? What about my uploads?**

On the Claude API, C2PA Content Credentials (signed manifests in a file's metadata) are added to supported media that Claude produces in the code execution sandbox and you download through the Files API. Supported formats include PNG, JPEG, GIF, WebP, TIFF, HEIC, AVIF, SVG, MP4, MOV, MP3, WAV, FLAC, and M4A.

PDFs are left unsigned, as are text files and office documents, since these aren't supported formats for signing. Your uploads are stored exactly as you sent them. If an uploaded file already has Content Credentials of its own, they are kept.